`SDKBackgroundTasksChangedMessage` (`subtype: "background_tasks_changed"`, Claude Code v2.1.203 or later) is not sent at startup in the TypeScript Agent SDK. A host therefore shouldn't wait for an initial list of background tasks. It should set its cached set to empty whenever the session's CLI process starts or restarts, and the next membership change will fill it again.

```typescript
// Run whenever the session's CLI process starts or restarts
liveTasks = [];
```